**Q: Say Greptile's reviewer notices something odd in my pull request. What does it do next?**

It decides that for itself. Greptile's code review agent is built on the Claude Agent SDK and ran on Opus 4.5 at the time of Anthropic's case study. When it sees a calculation that looks unusual, or a function that differs from similar ones in the codebase, it can autonomously pick the next thing to investigate. It might read git history to learn why something changed, follow a commit back to its original pull request for the context, or check the code against patterns elsewhere in the repository. CEO Daksh Gupta put it this way: "It's acting like an investigative reporter or detective."